A wedding photographer's brand kit on claude.ai/design has grown over many seasons of added images. When she checks whether it can move to Claude, she gets no list of problem files, just one line: "It's too large. Make it smaller."

In standalone Claude Design, the "Check whether this design system can move to Claude" card shows that message when the whole design system is too large, instead of listing individual files. The fix is to remove files she doesn't need and then check again.

The uploads folder is an easy place to start trimming, because it often contains duplicate files. She keeps removing files and clicking "Check again" until the card says "Nothing found in the way," then moves the design system the same way as a project, before the standalone site closes on December 14, 2026.